**`ANTHROPIC_CUSTOM_HEADERS` for a Bedrock Guardrail**

`ANTHROPIC_CUSTOM_HEADERS`, placed in the `env` block of the Claude Code settings file, applies an Amazon Bedrock Guardrail (a content filter) when there is no Claude apps gateway. The value holds two headers separated by `\n`, one for the Guardrail identifier and one for its version:

```json
{
  "env": {
    "ANTHROPIC_CUSTOM_HEADERS": "X-Amzn-Bedrock-GuardrailIdentifier: your-guardrail-id\nX-Amzn-Bedrock-GuardrailVersion: 1"
  }
}
```

Applying a Guardrail through a Claude apps gateway follows a separate procedure.